**Q: What is this `wimse://` at the start of subjects in the Claude Tag gateway sample, and how much of the subject gets matched?**

It is the Workload Identifier URI form defined by the IETF WIMSE working group (draft-ietf-wimse-identifier). The sample (anthropics/claude-tag-wif-gateway-sample) holds the prefix as a single named constant in `gateway/constants.py` and checks that scheme.

How much is matched depends on the mapping. A subject pin matches the full identifier exactly, as that draft specifies. The optional `organization_principals` mapping is a deliberate policy exception: it matches one organization's complete prefix, anchored at `/agent/`. The optional channel mapping does not match the identifier at all.